**What kind of content belongs in a `system.message`?**

*I'm new to Claude Managed Agents and just found this event. Before I start stuffing things into it, what is it actually intended for?*

Use it for context that should shape the agent's behavior from that point on. Three typical uses are a different persona (switching to a patient tutor's voice), revised constraints (keeping answers under five sentences), and context fetched at runtime (the user's current timezone). These fit because the content of a `system.message` applies to the turn it accompanies and to all subsequent turns in the session. A useful test is whether you want the text still in effect several turns later. The event appends to the system context without replacing the agent's `system` prompt, and it works only when the agent's primary model supports it.